A university IT team paused its session sync over the summer. When the job restarts, it asks for every cloud session changed since its last run two months ago, and the first request fails with HTTP 400.

The job uses the Claude Compliance API remote session list, `GET /v1/compliance/apps/sessions/remote`, with `order_by=updated_at`. In that order, the `updated_at.gte` or `updated_at.gt` bound on the first page cannot be more than 30 days in the past. An older bound returns an `invalid_request_error`:

```text
With order_by=updated_at, updated_at.gte or updated_at.gt must be within the last 30 days. To read older sessions, use order_by=created_at.
```

To reach the older sessions, the team lists in the default order, `order_by=created_at`, and removes the `updated_at` filter, since that filter works only with `order_by=updated_at`. Routine polling can then resume with a bound inside the 30-day window.